# How to Supply Inputs to `/analyze-option-vol`

This guide covers the inputs of `/analyze-option-vol`, the option volatility command in the partner-built LSEG Financial Analytics Plugin in the anthropics/financial-services repository.

**Start from the argument form.** The command accepts an underlying followed by two bracketed arguments:

```
<underlying e.g. .SPX or EURUSD> [strike] [expiry]
```

**Name the underlying.** The underlying asset is the one input you must give. When the command asks for it, the expected format depends on the asset class:

- An equity or index uses RIC format, such as "VOD.L@RIC" or ".SPX@RIC".
- A future uses RICROOT format, such as "ES@RICROOT" or "CL@RICROOT".
- A currency pair uses its ISO pair, such as "EURUSD" or "USDJPY".

**Decide which optional inputs to set.** Three inputs can be left out, and each has a default:

| Input | Default |
|---|---|
| Strike price | ATM (at the money) |
| Expiry date or tenor | 3M (three months) |
| Call or put | Both |

**Expect the asset type to steer the tool choice.** After gathering input, the command tells Claude to work out what kind of asset it is dealing with, so that the correct volatility surface tool is selected. Equities, indices and futures go to `equity_vol_surface`. FX pairs go to `fx_vol_surface`.

**Look to the skill for interpretation.** Domain knowledge on reading the vol surface and on analyzing Greeks, the sensitivities of an option's price, sits in the option-vol-analysis skill, which the command points to.